**I figured a command-line flag beats everything. Can `claude --settings` override what my company's admin has set?**

It can't. Claude Code applies `--settings` above your user, project, and local settings files but below managed settings, the settings an organization deploys. The flag can override your own files and your team's committed file for one session, while your organization's policy still ranks higher.

The flag accepts JSON in two forms: written inline on the command line, or as a path to a file. Some keys are off limits to it altogether. It cannot set `Managed` or `Global config` keys, and it also cannot set certain user settings keys, `prependPlugins` being one example.